Some workloads combine many calls with little tolerance for waiting: labeling product reviews, picking a handler for each message, pulling values out of forms, or doing delegated steps for a larger agent. These are classification, routing, extraction, and subagent tasks, all of them examples of high-volume, latency-sensitive work. The Claude model built for that kind of work is Claude Haiku 5.5.